**Q: Claude Code says "this computer's history stays with an organization's sign-in." What does it want from me?**

It wants you signed in to a specific organization, with competing settings cleared first. The message `this computer's history stays with an organization's sign-in` is caused by the policy of a Claude Enterprise organization. Resolve it in this order:

1. Unset any other credential setting or cloud provider setting that you have configured for Claude Code.
2. Unset any gateway setting as well.
3. Sign in to the Claude Enterprise organization whose policy caused the message.

If you belong to more than one organization, choose the one whose policy triggered the message in the last step.